**Pattern study: limits that are solved by looking somewhere else**

Several restrictions on Claude Models on Google Cloud (Anthropic managed), the Anthropic-run Claude API reached through a Google Cloud project, have the same kind of answer: the thing you want is in a different place.

**A different environment.** In Claude Managed Agents, memory stores (beta) aren't supported inside self-hosted sandboxes (beta) on this offering. A session that relies on memory stores belongs in a cloud environment.

**A different codebase.** The `ant` CLI and the Python, TypeScript, and Go SDKs ship pre-built self-hosted workers, and none of them supports this offering. The worker becomes your own code, which calls the Environments Work endpoints directly and holds the IAM permissions for environments.

**A different platform.** Signing in with Claude (beta) isn't supported. An app that needs it is created in an organization on the first-party Claude API.

**A different project.** Enabling HIPAA readiness in the Claude Console requires an organization without zero data retention (ZDR). Where a ZDR arrangement exists, a separate organization in another Google Cloud project takes on HIPAA readiness. It needs active negotiated pricing of its own, and enabling the setting there is permanent.

**A different copy.** Accepting Anthropic's Business Associate Agreement (BAA) in the Console normally leads to an emailed record at the account setup address. A customer-managed encryption key on any workspace means the email might not come, and the **HIPAA compliance** card is then where you download the BAA.

Three other features are also unavailable on this offering: MCP tunnels, linked billing (beta), and workload authorization grants (beta).